**Q: Can different departments get different access to the same Claude plugin? Engineering needs it daily, Legal only sometimes, and nobody else needs it.**

On a Claude Enterprise plan, yes. Group-level plugin access lets an admin override a plugin's organization-wide installation preference for specific groups. In your case, you could auto-install the plugin for the Engineering group, make it available for Legal to install on their own, and hide it from everyone else. You configure this on the Organization settings > Plugins & skills page, and doing so requires either the Owner role or a custom role that includes managing the organization's libraries. Group-level access is an Enterprise feature, while plugin marketplaces themselves are available on both Team and Enterprise plans.